# Reference card: names removed from the Claude Java and Ruby SDKs at `2026-10-21`

The Java and Ruby SDK releases that first use Claude API version `2026-10-21` delete several members. This card lists five of them and what to do about each.

| SDK | Removed | Action |
| --- | --- | --- |
| Java | `AnthropicBackend.getBaseUrl()` | Call `baseUrl()` |
| Java | `FoundryBackend.getBaseUrl()` | Call `baseUrl()` |
| Java | `baseUrl(Optional<String>)` on the `HttpRequest` builder | Call `baseUrl(String)` with a non-null value |
| Ruby | `Anthropic::VertexClient::DEFAULT_VERSION` | Stop referring to it |
| Ruby | `Anthropic::BedrockClient::DEFAULT_VERSION` | Stop referring to it |

**`AnthropicBackend`.** This one is a plain rename. The value that `baseUrl()` returns is what `getBaseUrl()` returned in v2.

**`FoundryBackend`.** Here `baseUrl()` reports the URL that requests are sent to. If you set a base URL, you get that one. If not, you get the URL built from the resource. In both cases the string ends in `/anthropic`, which matters if you log it, compare it, or append a path to it.

**The `HttpRequest` builder.** One way to set the base URL is left, and it rejects `null`. Code that held the URL in an `Optional<String>`, or in a variable that might be `null`, has to settle on a real string before the call:

```java
HttpRequest request = HttpRequest.builder()
    .method(HttpMethod.GET)
    .baseUrl("https://api.anthropic.com")
    .build();
```

**Ruby platform clients.** Both the Vertex client class and the Bedrock client class lose `DEFAULT_VERSION`. A search for that constant name across application code and tests finds the references to either one.